Keeping the prompt cache valid while a server tool moves to a newer version became possible on the Claude API on September 22, 2026, in beta. The `tools` parameter stays untouched. Instead, a system message placed mid-conversation holds a `tool_addition` block with `tool: {"type": "tool_definition", "definition": {...}}`. Brand-new tools and schema changes go in the same way. One beta header enables this and also covers adding or removing tools by reference: `inline-tools-2026-09-15`.